A logistics company runs its dispatch assistant on its own Kubernetes cluster. Last week the team changed the key that protects stored credentials, and today it went back to the previous version of the software. The log now says `sealed under a different encryption key`.

In self-hosted Claude Managed Agents, this message during a rollback or a restore is fixed by giving the old server the keys from your encryption key rotation and then starting it again. Where the keys go depends on how you deploy. On Kubernetes, as here, set them in the `cma-server-keys` Secret. On Docker Compose, set them in the old `.env`. The two variables involved are `CMA_STORE__CREDENTIALS_ENCRYPTION_KEY` and `CMA_STORE__CREDENTIALS_ENCRYPTION_KEYS_RETIRING`.